An e-learning company generates quiz records with Claude from two services. The PHP service describes the record as a class and runs fine, while the new Java service refuses a similar definition because of one constraint. The difference comes from how each Claude SDK helper for structured outputs, the feature that makes Claude's reply follow a JSON schema, handles a schema derived from a type.

Four of the helpers transform that schema: `zodOutputFormat()` in TypeScript, the generic `Create<T>()` overload in C#, a struct passed as the schema in Go (beta), and a `StructuredOutputModel` class in PHP. Java behaves differently. After `outputConfig()` derives the schema, the Claude Java SDK leaves it untransformed, validates it locally, and rejects constraints that the API does not support. The Java developer therefore has to define the class with constraints the API accepts.